**Anthropic's Entra app compared with a bring-your-own app**

The Claude Office add-in can read per-user config from `extn.<key>` claims in a user's ID token. What an admin has to do depends on which Entra app the token comes from. The comparison follows the `update-user-attrs` command of the `claude-for-msft-365-install` plugin.

| | Anthropic's app (`c2995f31-…`) | Your own app (`graph_client_id`) |
|---|---|---|
| Schema | Eight attributes already registered, nothing to create | One directory extension per needed key, named exactly as the config key |
| Token claim | Arrives as `extn.<key>` | Arrives as `extn.<key>` once added as an ID-token optional claim |
| Name written through Microsoft Graph | `extension_c2995f3111e74882b7a7ef9def0a0266_<key>` | `extension_…_<key>` with your app's ID, no hyphens |
| Usable keys | The eight registered keys only | Any config key except six |
| Value length | 256 characters at most | 256 characters at most |

Because the token on a bring-your-own setup comes from the customer's app, the `extension_c2995f31…_<key>` attributes do nothing there. An admin who doesn't want to register directory extensions can use a bootstrap endpoint instead, which the admin hosts to return config to the add-in.

The six excluded keys are `entra_sso`, `graph_client_id`, `graph_cloud`, `entra_scope`, `gateway_auth_source` and `allow_1p`. The add-in reads them from the manifest only, so a directory extension cannot carry them. Length rules out some other values: most `access_policies` arrays exceed 256 characters and belong in the manifest or a bootstrap response.